**Q: Odd one. My Pydantic model has min and max bounds and works fine with Claude structured outputs, yet I read that `minimum` isn't supported. What's happening, and can I paste the same schema in as raw JSON?**

The SDK is covering for you. Structured outputs hold Claude's response to a JSON schema but don't support constraints such as `minimum` and `maximum`. When you supply a Pydantic model in Python or a Zod schema in TypeScript, the Claude SDK automatically removes unsupported constraints from the schema it sends to the API, then validates them client-side.

That handling doesn't extend to raw schemas. A raw schema in `output_config` is sent unchanged, so remove the unsupported keywords yourself and check those rules in your own code.